A radio station's archive assistant reaches its servers over a Claude Enterprise MCP tunnel on Docker Compose. The engineer has saved a new credential to disk and wants to try it while the existing connection keeps serving.

Since a tunnel client reads the connect token at startup, the method is to start a second client, which picks up the new token from `data/connect-token`. The tunnel must be below its tunnel client limit. In the deployment directory, using the same shell as the other replacement steps, he runs:

```bash
OLD=$(docker compose ps -aq tunnel-client)
docker compose up -d --no-deps --no-recreate --scale tunnel-client=2 tunnel-client
NEW=$(docker compose ps -aq tunnel-client | grep -v "$OLD")
```

The first line captures the existing client in `OLD`. The second scales `tunnel-client` to 2. The third stores the added client in `NEW`. The next step uses both variables to remove the old client once the new one has authenticated.